Before Claude can ask to call one of an application's functions, the request has to tell it what the function is called, what it does, and which arguments it takes. Those three pieces go in the `name`, `description`, and `input_schema` keys of one object. For a function that texts a user, the Python dictionary looks like this:

```python
{
    "name": "send_text_to_user",
    "description": "Sends a text message to a user",
    "input_schema": {
        "type": "object",
        "properties": {
            "text": {
                "type": "string",
                "description": "The piece of text to be sent to the user via text message",
            },
        },
        "required": ["text"],
    },
}
```

Such an object is a tool definition, and the Claude API receives it in the `tools` list passed to `client.messages.create` in the Anthropic Python SDK.